Two versions of a prompt are competing at an online furniture shop. One asks Claude for warm, story-like product descriptions, and the other asks for short factual ones. The developer has been running each version separately and pasting the results into two spreadsheet columns so that the marketing lead can read them next to each other.

Output comparison mode in the Developer Console replaces that spreadsheet. Anthropic added the mode on July 9, 2024, and it compares the outputs from different prompts side by side. The developer uses it with the warm prompt and the factual prompt, then reads both descriptions in one view. Differences in length, tone and detail are visible together, which is what the pasted columns were meant to show.